A Claude connector, the link between Claude and an external service, gives Claude access only to data that the connecting user has access to. In short, Claude sees what the user sees. Connecting a work email account, for example, opens that user's own inbox to Claude and does not open the CEO's inbox.